**Q: Does Tines have a chat assistant? What can it reach?**

It has one, called Workbench. Anthropic's case study describes Workbench as Tines' universal AI copilot, driven by Claude Sonnet. It offers all the connectivity and workflow power of Tines, a workflow orchestration and automation platform for security and IT teams, inside a secure chat environment. For teams, the result is a conversational interface to Tines' full automation capabilities. Workbench sits alongside two other Claude-powered features in the platform: Automatic Transform Mode, which runs on Claude Haiku, and Agents, which also runs on Claude Sonnet.